Yesterday a research institute's link checker fetched a generated artifact through Claude's Compliance API. Today the same ID returns a 404 whose message names the resource type, and the developer wonders whether to try again tomorrow.

Usually there is no point. A 404 that names a resource or resource type means the ID in the path does not exist or was already deleted. Compliance API deletes are permanent, so for an ID that worked before, the content is usually gone. A Compliance API delete call or a retention policy removed it or, for a file or artifact, a user might have deleted its chat in claude.ai. The checker drops the ID from its queue.

Some 404s mean something else and must not trigger removal, including a bare `Not found` and 404s for files or projects in the new projects experience.